Requests from a help-desk bot at Leila's software company have started being rejected, although the company-wide input allowance has plenty of room. The bot's prompts are read mostly from the cache, and last week someone capped its workspace. The likely cause is the limiter type chosen in the Claude API's Set Workspace Rate Limits endpoint, `POST /v1/organizations/workspaces/{workspace_id}/rate_limits/{rate_limit_id}`.

A workspace limit of type `input_tokens_per_minute` or `input_tokens_per_minute_cache_aware` applies alongside the organization's limit, not in place of it. Cache reads count toward `input_tokens_per_minute`, so that limit can reject cache-heavy requests while the organization's limit still has room. Leila can clear it and set the cache-aware type, which does not count cache reads:

```json
{"limits": [
  {"type": "input_tokens_per_minute", "value": null},
  {"type": "input_tokens_per_minute_cache_aware", "value": 300000}
]}
```

The change takes effect within about an hour.